A consultancy reuses one setup script across clients to create Claude workspaces through the Admin API. For a garden-center chain, a create call ends with `workspace_created_incomplete`, and the consultant needs a recovery step that holds for every client organization.

With Enterprise Frontier Safeguards (beta), this error means the workspace now exists, so the create call must not be repeated. The response's message gives the next move. Usually it says to update the workspace, whose ID is in `error.details.workspace_id`.

One condition changes the handling. If the organization has Legacy Zero Data Retention (ZDR) and the message says to update the workspace, skip the update: archive that workspace and create a new one. The script therefore has to know whether each client's organization has Legacy ZDR. Without it, follow the message. With it, an instruction to update becomes archive and create.